**Three places a threaded request differs from an ordinary one**

A message thread is a beta feature of the Claude Messages API in which the server briefly keeps a conversation, so that later requests carry only what is new. The SDKs include a thread helper, but it is optional. A program can call the SDK's ordinary beta `create` method, which in Python is `client.beta.messages.create`, and manage the thread itself. It lists `message-threads-2026-08-12` in `betas` (a cURL request puts that value in the `anthropic-beta` header) and includes a `thread` field on every request of the thread. The program then owns the conversation history and resends it whenever a replay is needed.

The opening request is a *create*. It looks like an unthreaded call with the system prompt and all messages, plus the `thread` field and the beta. Later requests are *continues*, which name the previous reply's `id` and hold only the new messages.

```python
import anthropic

client = anthropic.Anthropic()

first = client.beta.messages.create(
    model="claude-opus-5-6", max_tokens=16000, cache_control={"type": "ephemeral"},
    system="You help travelers plan train journeys.",
    messages=[{"role": "user", "content": "I want to plan a weekend trip."}],
    thread={"type": "create"},
    betas=["message-threads-2026-08-12"],
)

second = client.beta.messages.create(
    model="claude-opus-5-6", max_tokens=16000, cache_control={"type": "ephemeral"},
    messages=[{"role": "user", "content": "What should I pack?"}],
    thread={"type": "continue", "previous_message_id": first.id},
    betas=["message-threads-2026-08-12"],
)
```

Reading the two calls side by side shows what changes and what stays. The `thread` value switches from `create` to `continue`, `messages` shrinks from the full conversation to the new turn, and `system` disappears. A continue request must leave out both `system` and `tools`, and sending either one, even as `null`, returns a 400. The fixed fields are repeated unchanged: both calls send the same `model`, `max_tokens` and top-level `cache_control`. Each response `id` can be continued once, so a third turn would point at `second.id`.